# Decision guide: conditional rules in sim_finalize.md

Several instructions in `sim_finalize.md`, the prompt that the Clinical Trial Forecast skill in Anthropic's `anthropics/life-sciences` repository gives Claude for documenting an accepted trial simulation, depend on what Claude finds. PTS is the simulated probability of success.

**Does a value need an entry in `parameter_metadata.json`?** It does if it is in `params.json`, whether as a parameter, failure mode, scenario or design constant. A number hard-coded in `simulate.py` needs one when it affects the result. Each entry has `display_name`, `description`, `category`, `type`, `distribution`, `base_value`, `low`, `high`, `is_key`, `evidence`, `sensitivity` and `code_ref`; `low` and `high` are the 90% interval or the admissible range.

**Is the parameter key?** Set `is_key` to true for 8-15 parameters, chosen because they move PTS most or embody the main judgement calls.

**Does the `results.json` tornado cover it?** If so, `sensitivity` records PTS at the parameter's 10th and 90th percentile. If not, it is null. For `evidence`, take 1-6 `{source, finding, citation}` objects from the `basis`/`sources` of `params.json` and keep the citation strings exactly as written there.

**How many constructions of the true effect exist?** With several, such as phase-2 translation, class/reference-class readthrough or a mechanism-based alternative, `anchor_convergence.png` shows them as horizontal point-and-interval bars, marks the simulation median and shades the convergence corridor. With one, it places the phase 2 point estimate, shrunk estimate, attenuated true-effect distribution and design assumption on the same axis.

**Does the re-run agree with `results.json`?** `finalize_log.txt` records any discrepancy, and the headline numbers may have none. A difference beyond Monte Carlo error means stopping and reporting it in the `issues` field of the returned JSON, where `pts_overall` must match `results.json` to 3 decimals.